# Four mistaken assumptions about Inference hooks traffic

Inference hooks, available to Claude Enterprise organizations, send governed requests to an AI security server that the organization or its vendor operates. Teams building that server often start from beliefs like these.

**"A server that never denies has no purpose."** Real-time transcript archival is a server of exactly that kind. It saves each transcript as it arrives and always returns `allow`. Transcripts are pushed to you, which makes it an alternative to polling the Compliance API.

**"With Validate tool calls on, every tool call gets its own check."** `tool_call` events might omit calls to certain tools that belong to claude.ai itself. Examples are tools that give Claude the user's local time, read the user's own past chats and saved memory, end the chat, switch to a larger model, search for other tools, suggest starting research or turning on web search, and list, search for, or suggest connectors, plugins, or skills. Those calls and results stay in the conversation and appear in the next `prompt` event, provided there is one.

**"Smart reports are entirely outside the hook."** Only part of the feature is. The model calls Anthropic makes to build the organization's smart reports are not governed. Whatever a user types or uploads while creating a report is governed.

**"Anything named Claude Security is handled the same way."** Claude Security scans (beta), the hosted scans of connected repositories, make model calls that never reach your endpoint. Two related activities are governed: a session that a user opens to fix a finding, and the Claude Security plugin in Claude Code.